Anthropic's Zero Trust for AI agents guide sets two priorities for teams mapping their detection coverage against MITRE ATT&CK, the standard vocabulary of attacker techniques. Lateral movement and credential access should be covered first. The guide's explanation is that these are where attackers accelerated by AI will get the most leverage from agent identities they have compromised.